The `source` field of a `marketplace.json` plugin entry gives the plugin's location, and `name` gives its name. This entry references a plugin committed at `plugins/deploy-tools` in the marketplace repository, in a form accepted by organization sync, the claude.ai feature that distributes an organization's plugins from a Git repository:

```json
{
  "name": "deploy-tools",
  "source": "./plugins/deploy-tools"
}
```

The relative path starts with `./`, as Team and Enterprise plans require.